During a security review of a helpdesk connector, Tomás resends a signed sign-in token captured from a test run, and the server hands out a second access token. Then he tries a token addressed to a different server, and that works too. Both results block launch for Enterprise Managed Auth, the feature on Claude Team and Enterprise plans that lets organizations connect users to a connector automatically.

In this flow Claude sends an identity assertion, a signed JWT, to the connector's authorization server with the jwt-bearer grant. The server must refuse an assertion that is presented a second time. It must also refuse an assertion whose `aud` claim isn't the authorization server's own issuer. Tomás files both as fixes and reruns the two tests, expecting a refusal each time.